**I'm looking through what the Fourthwall merch plugin exposes to Claude. Am I right that its checkout tools all share one naming prefix?**

Yes. The Fourthwall plugin's listing in the Claude marketplace shows a family of eleven checkout tools, and every name begins with `checkout_session`:

- `checkout_session`
- `checkout_session_add_product`
- `checkout_session_blanks`
- `checkout_session_checkout`
- `checkout_session_colors_save`
- `checkout_session_detail_previews`
- `checkout_session_editor_init`
- `checkout_session_editor_save`
- `checkout_session_payment_status`
- `checkout_session_retry`
- `checkout_session_status`

The first is the bare prefix, and the other ten add a suffix joined with underscores. Two of them are easy to confuse: `checkout_session_status` and `checkout_session_payment_status` are separate entries in the Fourthwall tool list.